A team hosting its own environment for cron-triggered agent sessions has to leave out `github_repository` and `file` resources, both of which depend on a cloud environment. The same team can still use a memory store with its Claude Managed Agents scheduled deployment (beta). The Claude Console form currently has no such option for self-hosted environments, which makes an SDK or direct API call the route for adding it.